Same user, same machine, same lockfile: unless all three hold, the `ant` CLI lets a second `ant apply` proceed alongside the first, so the rule of one apply of Claude API resources at a time is yours to enforce. In GitHub Actions, a later run should wait in line and then read the `claude-lock.json` its predecessor committed. A concurrency group provides the waiting, and checking out the tip of `main` provides the fresh lockfile:

```yaml
jobs:
  apply:
    concurrency: ant-apply
    steps:
      - uses: actions/checkout@v5
        with:
          ref: main
```